**Surely I have to delete the old turns myself after compaction on the Claude Messages API, or the model sees them all again?**

Deleting them is optional. With threshold compaction (beta header `compact-2026-01-12`, edit type `compact_20260112`), the API disregards every content block that precedes the `compaction` block, which is the block holding the summary. That leaves two approaches. You can leave your message list intact and let the API remove the compacted part, or you can trim the list yourself and send only the `compaction` block and what follows.

Two cases call for keeping the originals. If the block's `content` is `null`, nothing was compacted. If you use async tools, a call may still be running at the block, so only the keep-everything approach is always safe.